Every turn of a commerce-agents reference agent can take the whole previous conversation from cache, earlier context messages included, because per-request text is added as a message and the conversation only grows at the end. The alternative has two costs: changing bytes in the static system block or in the tool list would break that cache span on each request, and the thinking blocks signed by the model over the conversation would become invalid. Models before 5.5 are handled differently, with the text in a second system block. This reasoning is set out in the commerce-prompt-caching skill of the commerce-builder plugin.